Whatever goes wrong in a crossword-clue generator, the user sees "Something broke," because the Python code wraps its Claude API call in `except Exception`. The developer would like slow responses to get a friendlier message of their own.

The Anthropic Python SDK has a dedicated exception for this case: a request that exceeds its timeout raises `anthropic.APITimeoutError`.

```python
import anthropic

client = anthropic.Anthropic(timeout=20.0)

try:
    response = client.messages.create(
        model="claude-opus-5-6",
        max_tokens=1024,
        messages=[{"role": "user", "content": "Write a clue for OTTER."}],
    )
except anthropic.APITimeoutError:
    print("That took too long. Try again?")
```

One behavior affects when the message appears. The SDK retries timed-out requests according to `max_retries`, the client's retry count, which defaults to 2. If the friendlier message should follow the first timeout, the developer sets `max_retries=0` to turn automatic retries off.